A veterinary practice suite has three Claude-powered features, each on a different model, and one shared line in the system prompt about "communicating well." Staff still complain. The Claude Opus 5 feature writes overlong pet-care answers, and the two inventory agents work in near silence.

Communication defaults vary by model, so each feature needs its own fix. Claude Opus 5's default user-facing responses can run long, so its prompt should explicitly ask for conciseness. Claude Fable 5.1 tends to write few progress updates during long tool-calling turns: remove any instruction that holds updates back, then request them. Claude Fable 5.2 sometimes writes few updates during long runs of tool calls and might make its first call without saying what it's about to do, so ask it for an opening line and for regular updates.